Before allowing hosts for per-agent OAuth tokens (workload authorization grants, beta), confirm that the standard steps fit your self-hosted Claude Managed Agents server. List agents through the API and look in a server's `info`-level log for that call's `/v1/agents` `request` line. No line, or a status other than `200`, calls for correcting the request or log level and retrying. Status `200` clears you to proceed unless the line has a `workspace` field. In that case the steps could open other hosts, so stop and consult the release archive's documentation on `config.mcp.allowed_hostnames`.